The Messages API is what Claude in Amazon Bedrock serves on `bedrock-mantle`, at `/anthropic/v1/messages`. It supports structured outputs, citations, thinking, prompt caching, and, in beta, Resumable Messages. This Ruby SDK call uses it with Claude Opus 5.5:

```ruby
require "anthropic"

client = Anthropic::BedrockMantleClient.new(aws_region: "us-east-1")

message = client.messages.create(
  model: "anthropic.claude-opus-5-5",
  max_tokens: 1024,
  messages: [{role: "user", content: "Hello, Claude"}]
)
```

Five other API endpoints are missing from `bedrock-mantle`: Message Batches, Models, Admin, Compliance, and Usage and Cost.